Two errors on a credited retry of a refused Claude request call for different handling. If the API answers 529 and says redemption is temporarily unavailable, the credit token is not lost and the SDK handles the retry, so application code has no reason to simplify the request. If it answers 400, the application steps down to a simpler retry. For that reason, Python code using the fallback credit beta (`fallback-credit-2026-07-01`) advances through its attempts only on `except anthropic.BadRequestError`.